**How many Postgres connections does the pool in self-hosted Claude Managed Agents open? Is the limit shared across servers?**

The limit is per server. `store.pool_max_conns` (`CMA_STORE__POOL_MAX_CONNS`) is the largest number of database connections that one server's pool opens. It defaults to `24`, the lowest accepted value is `4`, and it applies only with `store.backend: postgres`. With three servers at the default, the pools could open up to 72 connections between them.

To shrink the pool, edit the YAML settings file and restart your servers:

```yaml
store:
  pool_max_conns: 12
```

Write the number as plain digits, without a sign, a leading zero, or an underscore.